Stopping a wrong direction early, within the first few tool calls, saves significantly more time than waiting for Claude Code to finish an entire misguided approach, and the point matters most when multiple instances are running. Anthropic made that observation on November 17, 2025 in support of a founder's advice to watch the chain of thought closely and stay ready to escape and interrupt bad behavior. The founder was Tanner Jones, CEO of Vulcan Technologies.